**Creating a Claude Managed Agents agent on Amazon Bedrock**

To define a new agent for Claude Managed Agents on Amazon Bedrock, you need an IAM role, a model and a human-readable name. These go in `execution_identity`, `model` and `name`. Everything else can be left out, including a system prompt (`system`), a `description`, `metadata`, `mcp_servers`, `skills`, `tools` and a `multiagent` configuration. Neither the `anthropic-version` header nor the `anthropic-beta` header is mandatory. The request goes to the beta Create Agent endpoint:

```
POST /anthropic/v1/agents
```